A single successful run on a single model doesn't show that an Agent Skill is ready for other people. An author should first build three or more evaluations and exercise the Skill on realistic requests drawn from actual usage. If teammates are involved, their feedback should be worked in as well. Model coverage completes the list: the Skill needs testing across three Claude models, namely Haiku, Sonnet and Opus.